# Worked example: one control everywhere, one control by sensitivity label

An admin of Claude for Excel, deployed through Microsoft Foundry, has two requests. Response feedback should be off for everyone. File attachments should be off only in workbooks that carry a particular sensitivity label or one of its two sublabels.

**Request 1.** Feedback has no connection to the open file, so the admin lists the slug `thumbs` in `disabled_features`. That blocks thumbs up, thumbs down, and the follow-up prompt.

**Request 2.** The slug `file.upload` blocks attaching files to the conversation, but in `disabled_features` it would apply regardless of the document. Control scoped to documents belongs in the `access_policies` key. A statement there needs a resource in order to be scoped, because a statement without one acts exactly like `disabled_features`. The admin runs the setup wizard's `/claude-for-msft-365-install:access-policies` command. It and `/claude-for-msft-365-install:manifest` document both keys in full.

**Naming the label.** The admin uses `mip_label_guid` and avoids `mip_label_name`. Office for the web, Office for Mac, and SharePoint can save nothing but the label's ID in a file, and a `deny` statement that compares names would let such a file through. An ID matches a single label and excludes its sublabels, so the statement lists three IDs: the parent's and one for each sublabel.

**Slugs considered and rejected.** `addin.access` is the kill switch that makes the add-in refuse to run, which is far more than was asked. `code_execution` does not stop attachments. It removes server-side execution, where Claude runs Python in a sandbox off the user's device, and attached files then stay in the add-in to be read there. It has no effect on web search or on the code that Claude runs in the add-in to read and edit the open workbook.